**Q: One report for campaigns across all my search accounts, using the Windsor.ai plugin for Claude. Possible?**

Yes. The Windsor.ai for Search Ads plugin has a slash command for this:

```
/campaign-report
```

It produces a campaign performance report across every connected Google Ads, Microsoft Ads (Bing Ads) and Yahoo! JAPAN Ads account. The scope is the accounts that you have connected, so an account has to be connected to be part of the report. The plugin's `search-ads-get-started` skill handles connecting or reconnecting accounts on those three platforms.